# Plugin-scoped agent types in Claude Code subagent hooks

A plugin-scoped identifier such as `my-plugin:reviewer` is the agent type of a subagent shipped by a Claude Code plugin. `SubagentStart` and `SubagentStop` matchers filter on this identifier, not on the bare `name` in the agent's frontmatter. Because of the colon, Claude Code treats the matcher as a regular expression. For an exact match, anchor it with `^` and `$`.

```json
{
  "hooks": {
    "SubagentStop": [
      {
        "matcher": "^my-plugin:reviewer$",
        "hooks": [
          { "type": "command", "command": "/path/to/script.sh" }
        ]
      }
    ]
  }
}
```